**Bringing over instructions, memory notes, and missing skills**

Instructions, memory notes, and any skill absent from **Plugins** or **Customize > Skills** need a click from the user once Claude Desktop has moved from a cloud provider to Claude Enterprise. Each listed instruction set has **Add instructions**, an absent skill calls for **Import…**, and **Add to memory** is repeated until **Notes from Cowork** is gone, which works only with memory on. Because Claude may skip notes on how it should respond, users put those in their instructions themselves. All three buttons are in **Settings > Privacy > Import**.